An IAM statement that allows `List*` or `Create*` on workspace ARNs still leaves a principal unable to request higher rate limits on Claude Platform on AWS. The actions involved are scoped to the account, so only a statement with `"Resource": "*"` can allow them. Reading the policy document is how you confirm that a given policy has such a statement, and that holds for other AWS managed policies as well. The policy known to grant both `ListAccountRateLimitIncreaseRequests` and `CreateAccountRateLimitIncreaseRequest` is `AnthropicFullAccess`.